# Design note: members-only tools in Claude Tag

**Subject.** Claude Tag, in which Claude serves a team from within its channels, allows a tool to be connected to a single private channel and no other. The method matches the one used for a public channel. This note describes the three controls that shape such a connection, using a billing system connected to a private finance channel as the case.

**Control one: channel membership decides who can ask.** Only members of the private channel can have Claude use the tool. For the billing system, that means the people in the finance channel.

**Control two: Claude's account decides what can be done.** An account is created for Claude, and its permissions set the ceiling on Claude's actions in the tool. That account is kept to the least access the work needs.

**How the first two interact.** Everything the account can read becomes available, through Claude, to each member of the channel. If the billing account can read a record, any finance channel member can get at it by asking Claude. Membership thus functions as the access list for the tool, which is the reason to keep the member list tight.

**Control three: the tool's log records the activity.** Claude acts under its own account in the team's connected tools, so every action is attributable. To find out what Claude did in the billing system and at what time, read that system's own log.